**Can subagents in Claude Code start MCP tasks, or is it main conversation only?**

Both can, outside the cloud, but subagents face tighter limits. A call from the main conversation is eligible to become an MCP task, a long job that the MCP server runs itself. A subagent's call is eligible only when all of these are true:

- The subagent isn't a fork, and the main conversation started it.
- The session is an interactive terminal session that fetches feature flags.
- Claude Code is v2.1.331 or later.
- The MCP server isn't one defined in the subagent's own file.

Calls from anywhere else don't qualify. The remaining requirements still hold as well, such as a server that supports tasks, and the server decides per call whether to start one.